**My ops colleague would rather run a command-line tool than embed an SDK. Is that possible for the machine that serves our self-hosted Claude Managed Agents environment?**

Yes. The `ant` CLI includes a prebuilt worker, so your colleague can use that one. A worker is the piece that claims sessions from a self-hosted environment and executes the tool calls of those sessions.

Prebuilt workers also ship in three SDKs: Python, TypeScript and Go. That gives four places to get one, and the job is the same in each: claim sessions, then run their tool calls. If your team later wants the worker inside a Python, TypeScript or Go codebase, the SDK for that language has one ready.